# Review checklist: AWS resources behind the Claude Office add-in's Bedrock path

This checklist covers the IAM resources that the setup wizard in Anthropic's claude-for-msft-365-install plugin creates so that the Claude Office add-in can call AWS Bedrock.

**OIDC provider**
- It registers the Entra issuer, and its ARN is deterministic: `arn:aws:iam::<account>:oidc-provider/<issuer>`.
- A thumbprint is expected. `aws iam create-open-id-connect-provider` can't be called without one, although AWS checks major identity providers against its own trust store. The wizard takes the SHA-1 fingerprint of the `login.microsoftonline.com` certificate by piping `openssl s_client` into `openssl x509 -fingerprint -sha1`.
- An `EntityAlreadyExists` error during setup is harmless and means the issuer already had a provider. Any client ID that it lacks is added with `aws iam add-client-id-to-open-id-connect-provider`.

**Trust policy of the `ClaudeBedrockAccess` role**
- The action is `sts:AssumeRoleWithWebIdentity`, and the principal is the Entra OIDC provider.
- A `StringEquals` condition on `<issuer>:aud` compares the token's `aud` with the app's client ID. It is the security boundary, and it limits the role to tokens that Azure minted for the Claude add-in.
- For a role that existed before setup, confirm that the condition lists the app's client ID. Any fix should begin from the output of `aws iam get-role --role-name ClaudeBedrockAccess --query Role.AssumeRolePolicyDocument`, because `aws iam update-assume-role-policy` overwrites the entire trust policy.

**`BedrockInvoke` permissions policy**
- The statement allows two actions on two resource patterns, where `ACCOUNT` is the AWS account ID:

```bash
"Action": ["bedrock:InvokeModel", "bedrock:InvokeModelWithResponseStream"],
"Resource": [
  "arn:aws:bedrock:*::foundation-model/anthropic.*",
  "arn:aws:bedrock:*:'"${ACCOUNT}"':inference-profile/us.anthropic.*"
]
```